# Worked example: an AADSTS53000 error from Claude's Microsoft 365 connector

Dana connected her work account to Claude's Microsoft 365 connector from a home computer several days ago. Today she is on her company laptop, asks Claude to search Outlook, and gets an error. It shows the code AADSTS53000, says that a Conditional Access policy (a Microsoft Entra sign-in rule) blocked the request, and lists a Trace ID and a Correlation ID. This is how a block appears for someone already connected: it surfaces when Claude uses a Microsoft 365 tool, and both IDs are searchable in Entra.

**Finding the policy.** Her admin opens **Sign-in logs > User sign-ins (non-interactive)** in the Microsoft Entra admin center, skipping the interactive tab where Dana's own sign-in usually shows as successful. He filters by Dana, opens the failed entry, and reads the policy name on the **Conditional Access** tab.

**Interpreting the code.** AADSTS53000 means the policy requires a compliant device. The similar AADSTS530003 would mean it requires a managed device.

**Explaining why the laptop didn't help.** Claude's servers exchange tokens for Microsoft 365 access on Dana's behalf. Those server-side requests carry the device recorded when she connected, the home computer, rather than the one she is using now. In Anthropic's testing, Entra treats them as coming from Anthropic's outbound IP addresses.

**Rejecting the wrong fix.** The admin knows that excluding Anthropic's IP ranges is recommended for location and sign-in frequency policies, where excluding the two Claude applications isn't enough. He doesn't use it here, since on a device compliance policy it would turn the device check off for the connector.

**Resolving it.** Dana needs to reconnect Microsoft 365 from a device that meets the policy, and the remedy for AADSTS530003 is the same.